**Deciding which formula goes in a cell**

Standard leveraged buyout modeling conventions are the last resort when choosing a formula for a template cell. They apply only when the template and the user are both silent, and then any assumptions must be documented and real uncertainty taken to the user. The template speaks first, through a formula already in the cell, comments, labels and the pattern of nearby cells. The user's methods, assumptions and special requirements come second. Anthropic's lbo-model skill, part of the model-builder plugin in its financial-services GitHub repository, sets this order for Claude.